Code written to call a pre-built Skill on the Claude API needs no structural change to call an uploaded one. The request still includes the code execution tool and fills the `container` parameter with entries of the same shape, and the execution environment is identical. This holds because the two kinds of Agent Skills, Anthropic Skills and custom Skills, are distinguished solely by who supplies them and how they are managed.